**`user.define_outcome` on Amazon Bedrock**

`user.define_outcome` is the Managed Agents (beta) event that describes what the agent should produce, and it cannot be used on Amazon Bedrock, which does not support outcomes. A request that sends it fails with a 400 error. When that error has details, `error.details.error_code` is `feature_unsupported_on_platform`. The type name still appears among the `types[]` values of the Amazon Bedrock List Events endpoint.